**Forum question: why does my compaction setup fail on a message thread?**

**Question.** I added `thread` and the `message-threads-2026-08-12` beta header to my Messages API agent. Now I get 400 `thread_unsupported_request` with `"unsupported": ["context_management"]`. I use the `compact_20260112` edit with custom `instructions`. What can I keep?

**Answer.** The value `context_management` means the request uses context management or compaction that threads don't support. A thread accepts two forms.

1. Compaction at a token threshold, as the `compact_20260112` edit with `pause_after_compaction` set to `true` and no `instructions`. The default for `pause_after_compaction` is `false`, so set it yourself. Your `instructions` are enough to cause the 400.
2. Context editing, as `clear_thinking_20251015` with `keep: "all"`. Another `keep` value, a missing `keep`, or `clear_tool_uses_20250919` returns a 400.

Check your platform as well. Threads are available on the Claude API, Claude Platform on AWS, Claude Models on Google Cloud (Anthropic managed), and Claude in Microsoft Foundry. The accepted compaction form is available on the Claude API, Claude Platform on AWS, and Claude in Microsoft Foundry.

**Follow-up.** Could I switch to compaction on demand?

**Answer.** Not on a thread. Its `compact-2026-09-04` header may be sent, but setting the `compaction` parameter or sending a `compaction` block with a `signature` returns a 400, and only compaction on demand adds that `signature`.

If you need your current setup, send the full conversation without `thread`. Threads don't change pricing or rate limits. Once the compaction error is gone, you may meet other values in the same array: `cache_control` for more than 4 `cache_control` breakpoints, or `fallbacks` when the request sets `fallbacks` and your organization can't use it with threads. Treat an unfamiliar value as a signal to drop `thread`, since the list can grow.